`MessageAccumulator`, the Claude Java SDK helper that builds a final message from stream events, returns `{}` as a tool call's input in two cases: the input was cut off, or it isn't valid JSON. An application should therefore inspect both `stopReason()` and the input itself before it runs the tool.

```java
Message message = accumulator.message();
var stopReason = message.stopReason(); // check this and the tool input before running a tool
```